`inference_data_privacy` is the argument of the Admin API workspace update that carries a bucket detach in Enterprise Frontier Safeguards (EFS, in beta). This Python SDK call takes a workspace off its customer-owned bucket:

```python
client = anthropic.Anthropic()

workspace = client.beta.organization.workspaces.update(
    "wrkspc_01AbCdEfGhJkLmNpQrStUvWx",
    inference_data_privacy={
        "safeguards_storage": {"type": "internal"},
        "human_review": {"type": "enabled"},
    },
    betas=["efs-2026-10-01"],
)
```

Add `transcripts_storage` to the same request if it also names the bucket. `human_review` is `enabled` because Anthropic can refuse a detach that leaves Anthropic Human Review off.